Sorting machines by total downtime minutes exposes one kind of problem, and sorting them by how often they fail exposes another, each with its own fix. For that reason the Claude for Manufacturing plugin uses both sorts. Its `daily-production-report` skill orders the downtime log by minutes and by frequency, and the same rule, "Rank both ways, always," is given to Claude in bad actor mode, the asset-ranking batch mode of the plugin's breakdown-diagnosis skill.